**Q: I run VirtualBox on my Windows dev box, and Cowork keeps throwing virtualization errors when it starts. Is there a setting I should look at?**

Check whether the Windows hypervisor is set to launch at boot. That check applies when VMware or VirtualBox is installed on the same machine as Claude Desktop for Windows. Open an elevated prompt (one running as administrator) and run:

```
bcdedit
```

Find `hypervisorlaunchtype` in the output. It should read Auto. If it shows anything else, set it:

```
bcdedit /set hypervisorlaunchtype auto
```

Restart the machine after making the change, then try Cowork again.